**New to this, sorry. We operate Kubernetes ourselves, and each pod has a service account. Can that somehow count as a login for the Claude API?**

It can, through Workload Identity Federation (WIF). WIF is the Claude API feature that authenticates workloads with short-lived identity tokens from an identity provider you run, and for self-managed Kubernetes clusters the token it uses is the projected service account token.

Watch the vocabulary, because "service account" means two things here. The Kubernetes service account is the identity behind the pod's projected token. WIF also has Anthropic service accounts, which you create on the Anthropic side along with federation issuers and federation rules.

The steps for a self-managed cluster are in "Use WIF with Kubernetes" at https://platform.claude.com/docs/en/manage-claude/wif-providers/kubernetes.